**Passing a version, beta values or a workspace ID when listing skills**

A request to list skills in the Claude API can carry a version string, a set of beta values and a workspace ID, each in its own HTTP header. For the beta List Skills endpoint, `GET /v1/skills`, the version goes in `anthropic-version` (string), the beta values go in `anthropic-beta` (array of `AnthropicBeta`), and the workspace ID goes in `anthropic-workspace-id` (string). All three headers are marked optional. The Claude Platform on AWS example for this endpoint sends the workspace header as `anthropic-workspace-id: $ANTHROPIC_AWS_WORKSPACE_ID`.